**Definition headers of the Zoom Video SDK for Linux**

`zoom_video_sdk_def.h` is the header that holds the structures and enums of the Zoom Video SDK for Linux. `zoom_video_sdk_platform.h` holds platform definitions, and `zoom_sdk_raw_data_def.h` holds the raw data types. The last name begins with `zoom_sdk_`, without the word `video` that appears in the other two. The Linux API reference in the Zoom plugin of Anthropic's knowledge-work-plugins repository lists these three as essential headers.

```cpp
#include "zoom_video_sdk_def.h"              // Structures, enums
#include "zoom_video_sdk_platform.h"         // Platform definitions
#include "zoom_sdk_raw_data_def.h"           // Raw data types
```